**Q: Windows Meeting SDK bot is broken. What order do I check things in?**

The Zoom plugin's troubleshooting checklist for the Zoom Meeting SDK for Windows, in Anthropic's knowledge-work-plugins repository, asks four questions in a fixed sequence:

1. Does the code compile?
2. Does authentication succeed?
3. Does the meeting join succeed?
4. Does video capture work?

Stop at the first "no." A compile failure sends you to the checklist's Build Issues Checklist, an authentication failure to Authentication Issues, a failed join to Meeting Join Issues, and a capture failure to Video Capture Issues. You reach each question only after answering yes to the one before it, so a join problem is examined once authentication is known to succeed. Four yes answers mean you are all set.